An engineer was passed over for promotion and believes her background was the reason. Her lawyer needs to know what opening showing the claim requires. The claim-chart skill's element templates in Anthropic's claude-for-legal repository base Title VII disparate treatment on *McDonnell Douglas Corp. v. Green*, 411 U.S. 792 (1973), and list four prima facie elements, the showing the plaintiff makes before any burden shifts.

Those elements are membership in a protected class, qualification for the position, an adverse employment action, and circumstances giving rise to an inference of discrimination. For the fourth, the template says the circumstances are often that similarly situated employees outside the protected class were treated more favorably, or that someone outside the class filled the position. The lawyer therefore asks who got the job and how comparable colleagues fared. He confirms the baseline against his jurisdiction's pattern instruction before mapping.